**Q: Which attribute on Claude Desktop's `desktop_local_policy_check_failed` event gives me the machine name? I can't find it.**

None does, because the event doesn't name the device. Claude Desktop 5.1231.0 or later sends it to your collector when Claude Code's managed settings on a device replace your organization's policy and leave out a limit. Its attributes describe the session and cause: `tab`, `session_id`, and, in 19.28495.1 or later, `why`. To find the device, identify the user from the event's user attribution attributes, then ask that user. The warning in that device's `main.log` and diagnostic report names the affected session types, the missing limits, and the fix.